**Q: What's actually tied to the `signature` on a thinking block? Just the reasoning text?**

On the Claude API, the `signature` of a `thinking` block records three things about where the block came from: the model that produced it, the conversation record, and the previous thinking block.

Those records feed the checks that run when you send the block back on a later request. Because the producing model is recorded, the API can decide whether the model now reading the block is able to read it (the model check). The conversation record supports the prefix check, which tests whether the conversation before the block is unchanged. A block written by `claude-fable-5-1`, for example, is still identified as that model's block when you replay it to `claude-opus-5`.